Editing `system` on each request to insert the current running time looks like the easy way to keep Claude aware of the clock, and it is the wrong way on the Claude API. Leave `system` unchanged and add the time to the conversation instead, as a fresh message following the most recent user message. If the model accepts one, make it a mid-conversation system message. This is the correct placement for the elapsed-time technique, in which Claude is told that time matters and shown the time spent.